Turning a tool off in a Claude Managed Agents session does not rule out the agent naming it. Take a session where `web_fetch` is configured with `"enabled": false` and the agent names it anyway. The server refuses the call outright, and no permission policy is evaluated. Your client sees a tool-use event whose `evaluated_permission` is `"deny"` and which has no `evaluation` object, so code that handles denials must not assume that `evaluation` is present.